**Q: If someone gets a Warning under the claude-code-playground code of conduct, they can still message the people involved on social media, since that's outside the project. True?**

False. Warning is level 2 of the four enforcement levels in the Code of Conduct of anthropics/claude-code-playground, and it applies to a violation through a single incident or a series of actions. The person receives a warning with consequences for continued behavior and must have no interaction with the people involved for a specified period of time. That restriction includes unsolicited interaction with those enforcing the Code of Conduct, and it covers external channels like social media as well as community spaces. Violating these terms may lead to a temporary or permanent ban.